# Planning memo: tagging a large product catalog with Claude

**Goal.** Assign a category and a short summary to every item in a retail catalog, with each answer returned as JSON that our importer can parse.

**Feature.** We will use JSON outputs, the part of Claude's structured outputs that makes the response follow a schema sent in `output_config.format`.

**Which API.** The work goes through the Messages API, where structured outputs are available on all models. Claude Managed Agents is ruled out because it does not support them.

**Which platform.** Hosting is not a constraint. Structured outputs are offered on:

- the Claude API
- Amazon Bedrock
- Amazon Bedrock (bedrock-runtime)
- Claude Platform on AWS
- Claude Models on Google Cloud (Anthropic managed)
- Claude Models on Google Cloud (Google managed)
- Microsoft Foundry

**How to run the volume.** Structured outputs are compatible with batch processing, which handles them at scale for a 50 percent discount. Streaming also works and delivers the output in pieces, but nobody watches this job run, so batch processing is the better match.

**How to size it.** Token counting works with structured outputs requests and does its count without compiling the schema. We can measure sample items before committing to the full run.

**Two proposals we are declining.**

1. *Enabling citations so each summary points to supplier text.* The API returns a 400 error when citations are enabled with `output_config.format`, since citation blocks must be interleaved with text and a strict JSON schema conflicts with that. Adding web search would not supply them either: that request succeeds, yet its JSON holds no citations.
2. *Prefilling Claude's response with an opening brace.* Message prefilling is incompatible with JSON outputs.